**Authenticating with an API key instead of SigV4 on Claude Platform on AWS**

A principal that calls Claude Platform on AWS with an API key in place of AWS SigV4 needs two kinds of permission. One kind is the set of route-mapped IAM actions for the work itself, for example `CountTokens` for `POST /v1/messages/count_tokens`. The other permits the bearer token method of authentication and corresponds to no route of its own. That authentication-layer action is named `CallWithBearerToken`.